A developer maintaining a payer's claims-screening setup has a candidate rule that passed its clean-claims test. Two doubts remain: it may repeat an existing rule, and it depends on a lookup table he isn't sure is available.

The last two scrutiny gates in the propose-detectors step of the fraud-detection skill, from Anthropic's anthropics/healthcare repository, address these doubts. Gate 4, non-duplication, requires that the candidate not already be covered by the skill's existing detectors D1-D22. The check is made against the headers of the detector scripts:

```
scripts/dNN-*.js
```

Gate 5, reference availability, requires one of two things: the cited table is in reference.duckdb, or REFERENCE-DATA.md says where to fetch it. The table therefore doesn't have to be loaded already, as long as REFERENCE-DATA.md documents where to get it. The candidate must pass both gates to become a deterministic detector proposal.